**Q: Claude LTI key in Canvas: login URL and JWK value?**

When you create the Claude LTI Developer Key in Canvas LMS for Claude for Education, enter these two values:

```
OpenID Connect Initiation Url:  https://claude.ai/api/lti/login
JWK method:                     https://claude.ai/api/lti/keys
```

Both addresses start with `https://claude.ai/api/lti/`; the login one ends in `login` and the JWK one ends in `keys`. Keep them distinct from `https://claude.ai/lti/launch`, which belongs in the Redirect URIs and Target Link URI fields. A Canvas administrator fills in all of these on the form opened through Admin -> Developer Keys, "+ Developer Key," then "+ LTI Key."